Four values describe how far remediation of a policy gap has got in Anthropic's claude-for-legal regulatory-legal plugin: open, in-progress, closed and risk-accepted. Six values describe the kind of item being tracked: none, partial, full, new-policy, watch and comment-decision. A date field can stand for a regulation's effective date, an internal deadline or a comment deadline. These are, in order, the `status`, `gap_type` and `due` fields of gap-tracker.yaml, the file maintained by the gap-surfacer skill.